An output file of a Claude Managed Agents (beta) session is a file that the agent produced during that session. Such files do not always reach the file list the instant the session goes idle: they can take a few seconds to be listed. An absent entry in the first listing is therefore no proof that the agent skipped the file. Code that gathers outputs with the Anthropic Go SDK should run the listing again when something it expects is not there.

```go
files := client.Beta.Files.ListAutoPaging(ctx, anthropic.BetaFileListParams{
    ScopeID: anthropic.String(session.ID),
    Betas:   []anthropic.AnthropicBeta{anthropic.AnthropicBetaManagedAgents2026_04_01},
})
// Expected file absent right after idle? Repeat this call.
```